**Q: Weird one. My MCP servers and hooks work in a regular Claude Code cloud session, but in a thread inside a project they're just gone. Did I break something?**

Probably not, because that difference is expected. A Claude Code cloud thread in a project picks up less of the repository's configuration than an ordinary cloud session does. The thread starts without the MCP servers defined in `.mcp.json`, and without the hooks and permission rules in `.claude/settings.json`. It can also skip the repo's skills, agents, and commands. The same repository can therefore behave differently in the two places with no change on your side, so don't assume a hook or permission rule is active in a project thread just because it's committed.